**Q: I'm about to ship my first Windows app built on the Zoom Meeting SDK. What do I need to take care of before release?**

The Windows Meeting SDK deployment guide in the partner-built Zoom plugin, part of Anthropic's knowledge-work-plugins repository, lists four requirements for releasing or publishing the app. First, include the SDK files from `\bin`, the folder that holds the runtime DLLs. Second, include the required Microsoft VC++ (Visual C++) runtime libraries. Third, do not re-sign the protected SDK files, such as `CptHost.exe` and `CptShare.dll`. Fourth, run the cleanup command for upgrades, `cptinstall.exe -uninstall`, with administrator privileges before a new version is installed over an older one.